The most misleading errors in a deploy chain come from layers that fail closed, which is why a responder should say exactly which dependency degraded. Enforcement layers are the ones that fail closed, while enrichment layers fail open. This distinction is the position of Anthropic's On-Call Kit, where it is listed under "Rules this class taught us (the expensive ones)" in the deploy-rollout triage reference.